Marisol coordinates events, and she wants to hand a venue question from her public planning channel in Slack over to the facilities crew. Her worry is what they will see: a stray message with no origin would only confuse them.

With the `!fork` command in Claude Tag (Claude in Slack), the handoff arrives labeled. Inside the planning thread, where Claude is already participating, she writes:

```text
@Claude !fork #facilities check which rooms fit the workshop plan
```

Claude then posts a fresh top-level message in `#facilities`. That message contains Marisol's prompt and a link back to the planning thread. Claude's work continues in the replies beneath it, so the facilities crew gets an ordinary thread they can read and join. If she had left the channel out, the same top-level message would have appeared in her own channel. A named destination must be public, with Marisol and Claude both members.